# Migration Note: Replacing SPIRE with a Commercial SPIFFE Issuer While Keeping Claude API Access

An infrastructure group has been authenticating workloads to the Claude API with SPIRE and Workload Identity Federation (WIF), and it now wants to move to a commercial SPIFFE product. The move is supported on one condition: the new product must emit OIDC-compatible JWT-SVIDs, the signed JWTs that carry a workload's SPIFFE identity. SPIFFE is the CNCF standard and SPIRE is its open-source reference implementation, and Anthropic federates with any implementation that meets that condition.

## What behaves the same

The `sub` and `aud` claims do not depend on the vendor. The JWT-SVID spec defines `sub` as the workload's SPIFFE ID, and the SPIFFE Workload API requires the caller to supply `aud` when it fetches a token. The approach to Anthropic-side configuration, token use and federation rule scoping also applies to any SPIFFE implementation, provided that `iss` and `iat` are populated.

## What must be redone

- **Discovery and token retrieval.** SPIRE-specific instructions no longer apply. Set up the new issuer's OIDC discovery endpoint and JWT-SVID retrieval by following that product's own documentation.
- **`iss` and `iat`.** Anthropic requires both, and the spec mandates neither, so configure the new product to emit them.
- **The issuer match.** The `iss` value must equal the `issuer_url` registered on the federation issuer. In `discovery` mode, where Anthropic reads an OIDC discovery document over public HTTPS, that value is the discovery endpoint's public URL. SPIRE set it through `jwt_issuer`. If the new discovery endpoint has a different URL, the registered `issuer_url` and the tokens' `iss` both need to carry the new one.